Fallback credit offsets a caching cost that comes with retrying a refused Claude API request on another model. After a declined request (`stop_reason: "refusal"`), the retry starts with a cold prompt cache and writes the prompt to the second model's cache. Redeeming fallback credit avoids the cost of that write. The option applies on models that return a token.